Every time a home cook posts a dinner video, followers ask where to find the recipe. He has no website, and he is tired of pasting ingredient lists into private messages one by one.

The Saypage plugin for Claude, found in the Claude marketplace, addresses both halves of his problem. According to its listing, Saypage builds and hosts web pages on the user's own saypage.page address. The listing names link-in-bio pages, menus, guides and recipe pages as examples. It also says that the pages are sent by Instagram DM (direct message) to followers who comment a keyword. The cook could therefore have a recipe page hosted at his saypage.page address and ask viewers to comment a chosen word, such as "PASTA". Followers who comment that word get the page by DM.